`ip_address` and `user_agent` are key fields on four actor types in the Claude Compliance API Activity Feed. Each type pairs them with its own identifier:

- `user_actor`: `user_id`, `email_address`
- `api_actor`: `api_key_id`
- `admin_api_key_actor`: `admin_api_key_id`
- `unauthenticated_user_actor`: `unauthenticated_email_address`

One value needs care. On `platform_memory_store_created`, `platform_memory_created`, `platform_memory_updated` and `platform_memory_deleted`, an `ip_address` of `0.0.0.0` means no client address was recorded. It does not indicate whether the user or Anthropic performed the action.